# Design note: an idle-cost dashboard panel for Claude Code runners above capacity one

**Context.** Our Claude Code self-hosted environment (a public beta feature on Team and Enterprise plans) uses runners, the processes that execute cloud sessions on our hosts, started with `--capacity` above one. The panel should show spending by sessions that sit idle.

**Collection.** We set `OTEL_METRICS_EXPORTER=prometheus` on each runner host and `CLAUDE_CODE_ENABLE_TELEMETRY=1` in the session's environment. The second variable goes in the runner's environment because sessions inherit it; the wrapper script would also work. With both set, the runner re-exposes the counters and gauges of each session's child process on its own `/metrics` endpoint beside its own series.

**Mechanism.** The runner redirects each child's exporter to push over OTLP to a receiver on the health port that accepts loopback traffic only. Every series gains `session_id` and `client_platform` labels.

**Panel query.** The join key is `ccr_session_id`, which `label_replace` adds to the runner's idle metric because that metric doesn't carry it:

```text
sum by (ccr_session_id) (claude_code_cost_usage_total)
and on (ccr_session_id)
label_replace(
  claude_code_self_hosted_runner_session_idle_seconds > 600,
  "ccr_session_id", "cse_$1", "session_id", "session_(.*)"
)
```

Each row is a session idle for more than ten minutes, valued at the US dollar cost its Claude Code process has counted up to now. Changing `--capacity` later won't break the query, and further panels can swap in another Claude Code metric for `claude_code_cost_usage_total`.

**Constraints.** Session histograms are unavailable on this path, since they don't pass through. Child metrics whose names would collide with the runner's prefix are dropped. The runner evicts a session's series when the session ends.